Years of setting up JavaScript tooling have left Tomás with a reflex: whenever he installs a global package, he puts `sudo` in front of the command. He manages his command-line tools through npm and wants to add an AI coding assistant the same way.

Claude Code can be installed with npm, provided the machine has Node 18 or later. The command is:

```
npm install -g @anthropic-ai/claude-code
```

Tomás should drop his habit here. The npm install of Claude Code should not be run with `sudo`, because doing so causes file-permission problems later. He checks that his Node version is at least 18, runs the command exactly as written under his normal user, and then confirms the result:

```
claude --version
```